Single sign-on is the mechanism for keeping callers apart within one self-hosted Claude Managed Agents deployment. Turn it on, then map groups to the `developer` or `user` role. Keep the server API key, which reaches every environment in the deployment, for administrators only. This approach covers callers inside one deployment; tenants and trust levels each need a deployment of their own.